**403 and 503 error codes of Activate External Storage**

Activate External Storage, the Claude API beta method at `POST /v1/organizations/external_storage/{external_storage_id}/activate`, has two specific error codes that use a status other than 400. `sandbox_egress_restricted` comes with HTTP status 403, and `authorization_check_unavailable` comes with HTTP status 503. Both appear as the value of `error.details.error_code` in the response body. The method verifies pending External Storage, which is a bucket in the organization's own cloud account that Anthropic writes inference data to.